**What makes an earlier thinking block invalid?**

*Claude Fable 5.1, Claude API. What has to stay the same for a thinking block I send back to be accepted? And is a failure always a 400?*

The API runs a prefix check on each thinking block, the content block holding the model's reasoning from an earlier turn. A block passes only as long as everything ahead of it is unchanged. That covers three things: the system prompt, the list of tools, and every message that precedes the block.

A failed check is not always a 400. It might produce that error, and it might not, so write your code to cope with both outcomes. A request that went through without an error therefore doesn't prove that your history was left intact.